Cross-chain aggregation is only a fallback when TRES Finance balances are compared with DeBank tokens; a match on the same chain is always tried first. Each side carries the needed chain information: on the TRES side, the wallet's `platforms` array or the balance's context gives the platform, and on the DeBank side, every token from `all_token_list` has a `chain` field (for example `"eth"`, `"arb"` or `"bsc"`). This chain-aware approach to regular assets is required by tres-asset-balance-validation, a skill in the TRES Finance plugin for Claude Code.